**Q: Should my bad-JSON retry counter run for the whole agent session? And will `except ValueError` swallow API failures? (Claude API, Python, eager tool streaming.)**

No to both. When eager input streaming yields tool JSON that the Anthropic Python SDK can't parse, you re-issue the turn, and the limit applies to back-to-back failures of that single turn. Zero the counter whenever a turn streams through cleanly, and re-raise once it passes 2:

```python
json_retries = 0
while True:
    try:
        with client.messages.stream(
            model="claude-opus-5-6", max_tokens=64000, tools=tools, messages=messages,
        ) as stream:
            for event in stream:
                ...
            response = stream.get_final_message()
        json_retries = 0
    except ValueError:
        json_retries += 1
        if json_retries > 2:
            raise
        continue
    ...  # handle response.stop_reason
```

API errors are not `ValueError`, so this handler never catches them. They propagate to whatever error handling surrounds the loop.